The organization tunnel endpoints of the Claude API are all marked Deprecated in the beta reference. There are five of them: List Tunnels, Get Tunnel, Archive Tunnel, Reveal Tunnel Token and Rotate Tunnel Token. The first two use GET and the other three use POST.

```
GET  /v1/organizations/tunnels
GET  /v1/organizations/tunnels/{tunnel_id}
POST /v1/organizations/tunnels/{tunnel_id}/archive
POST /v1/organizations/tunnels/{tunnel_id}/reveal_token
POST /v1/organizations/tunnels/{tunnel_id}/rotate_token
```